Working in a monorepo with a huge number of files, Tomás types `@` in the Claude Code chat in VS Code to point Claude at a file, then waits for the suggestions to catch up. He has taken to copying paths from the Explorer instead.

The @-mention file search in the Claude Code VS Code extension became faster in large workspaces with version 2.1.327 (November 17, 2026), on one condition: `rg` has to be on the `PATH`. Tomás should confirm that the `rg` command is reachable on his `PATH`, then try the search again.

The results changed too. They rank much as they do in the terminal, with less tolerance for typos. If a misspelled file name that used to match no longer shows up, typing the name accurately is the fix.